`ant organization` and `client.organization` are the two entry points to the organization management endpoints of Claude Platform's Admin API, the first in the `ant` CLI and the second in the Anthropic SDK. The SDK spelling varies by language:

| Language | Form |
| --- | --- |
| C#, Go | `client.Organization` |
| Java, Rust | `client.organization()` |
| PHP | `$client->organization` |

Python uses the plain form, as in `client.organization.retrieve()`, which calls the organization info endpoint.